**Comparing the ways to work with Claude Security findings from other tools**

As of Anthropic's October 21, 2026 release, Claude Security's findings (the issues its scans report) can reach a team's tools by three routes.

| Route | How it works | What it covers |
|---|---|---|
| API | Integrates Claude Security into existing workflows | Listing and reading projects and findings, resolving or reopening findings, creating and managing projects and their repositories |
| Webhooks | Notify the team's systems | The arrival of a new finding |
| MCP connector | Available in Claude.ai and Claude Code | Pulling up a finding, asking Claude about it, starting the fix, and marking it resolved in the same session |

The API and the MCP connector both let a finding be resolved. The API additionally covers project and repository management, while the connector suits an engineer who wants to discuss a finding with Claude and begin fixing it.

Two controls set limits on access. A user can create a personal access token in Claude Security settings, and that token can see and change only what the user can. Separately, role-based access controls, new in this release, let admins decide who can view projects, triage findings, and create projects. An organization can therefore open Claude Security to more of the teams that own the code without granting all of them the ability to create projects. Admins enable the product in the admin console, where they also set who on their team can access it.